A working group lead has been developing an extension to the Model Context Protocol (MCP) in an extension repository. The proposal is now complete, and he intends to point the Core Maintainers at the document where it already lives and ask for a formal decision.

That link won't do for formal review. In the SEP review queue, where proposals (SEPs) wait for Core Maintainer review, an entry for formal review links to the SEP pull request in the specification repository at https://github.com/modelcontextprotocol/modelcontextprotocol.

The rule includes Extensions Track SEPs, which are proposed in the specification repository and not in an extension repository. He therefore needs the SEP pull request to exist in the specification repository, and the queue entry links there. A link to an extension repository is acceptable for a pre-review entry, which gives feedback without approval.